On his laptop, Arjun has a small server that should react when a sales call starts in Zoom. Zoom can't reach a machine sitting on his desk, and he doesn't want to deploy after every edit just to see whether a notification arrives.

Those notifications are webhooks, and the Zoom plugin's testing guide in Anthropic's knowledge-work-plugins repository recommends ngrok for testing them locally. ngrok exposes a local development server to the internet through a tunnel.

```bash
# Install ngrok
npm install -g ngrok

# Start your local server
node server.js  # Running on port 3000

# In another terminal, create tunnel
ngrok http 3000
```

ngrok prints a forwarding line such as `https://abc123.ngrok.io -> http://YOUR_DEV_HOST:3000`. Arjun takes the HTTPS address from his own output, adds `/webhook`, and enters the result as the webhook URL in Zoom Marketplace. With the sample address, that is `https://abc123.ngrok.io/webhook`.